`default_config.enabled` set to `false` starts every tool in `agent_toolset_20260401` switched off. In Claude Managed Agents (beta), the `default_config` object is the baseline for all tools in this built-in toolset, and per-tool entries in `configs` override that baseline. The entry below therefore leaves exactly three tools on, `bash`, `read` and `write`:

```json
{
  "type": "agent_toolset_20260401",
  "default_config": { "enabled": false },
  "configs": [
    { "name": "bash", "enabled": true },
    { "name": "read", "enabled": true },
    { "name": "write", "enabled": true }
  ]
}
```